The geographic region where model inference runs for a Managed Agents agent on Amazon Bedrock can be set on the agent's model configuration. If the agent leaves it unset, the workspace's default_inference_geo applies to requests instead. The agent-level value is what the Anthropic Terraform provider exposes as `model.inference_geo` on its `anthropic_beta_bedrock_agent` data source.

```hcl
data "anthropic_beta_bedrock_agent" "lookup" {
  agent_id = "<agent ID>"
}

output "inference_region" {
  value = data.anthropic_beta_bedrock_agent.lookup.model.inference_geo
}
```